"In this notebook we will build a research agent" is an opening line held up as one to avoid, along with objectives made of SDK mechanics such as "Use the `query()` function" and "Set up a `ClaudeSDKClient`". The preferred approach describes a real burden first, in this case engineers manually triaging failing GitHub Actions workflows, and brings in an agent afterward as the answer. These paired bad and good introductions are found in the style guide of the cookbook-audit skill in the anthropics/claude-cookbooks repository.